Before approving an automated tuning experiment for a car-parts retailer's support chat, the engineering manager asks how quickly it would pay for itself. The tool in question is `hillclimb`, the Claude API skill command that searches model, effort and prompt changes using evaluation runs, and it has two costs to count.

Anthropic's first search on tau2-bench retail, run September 6, 2026, spent $179 USD on evaluation runs and $228 USD on the search's own tokens. It moved the agent from Claude Opus 5 at default effort to Claude Sonnet 5 at `low`, with caching on throughout. The agent's tokens alone went from $0.135 to $0.047 USD per task, or about $1,350 to $470 USD at 10,000 conversations a month.

Multiply the expected per-task saving by your own volume and set it against both costs. A payoff isn't guaranteed: Anthropic's second search spent $120 USD and kept nothing.